Race organizers use a Claude API agent to build a cycling event in stages: survey roads, then place marshals, then draft the rider guide. Its code shortens the oldest map-query result on every turn, which keeps changing the history and misses the prompt cache each time. The agent runs on a model without the preserved-thinking check, so client-side pruning is available, but timing matters. Bulky tool results should be collapsed to one-line extracts at natural boundaries, such as when the road survey finishes. Between those prunes, the message array already sent stays byte-identical, so each prune costs one cold cache miss instead of a new miss every turn. Should the organizers move to a model that runs the check, the same prune would invalidate every later thinking block.